**Why are there two sets of session endpoints in the Claude Compliance API?**

Transcripts are divided into local sessions and remote sessions, and each family has its own endpoints.

Local session endpoints return transcripts of sessions on users' machines. They are captured while users are signed in with their Claude Enterprise account.

Remote session endpoints return transcripts of sessions that run in the cloud in Anthropic-managed environments. Two details qualify that description: Claude Tag sessions can also run on a self-hosted runner pool, and sessions in the new projects experience are remote sessions wherever they run.

Both families are content endpoints, so they serve Claude Enterprise data only and require a Compliance Access Key with the relevant scope.